`subject_prefix` has no valid use in an Anthropic federation rule that accepts Google-signed identity tokens. Such rules belong to Workload Identity Federation (WIF), which exchanges a Google Cloud workload's identity token for a Claude API access token. The field is unsuitable because of how Google fills the `sub` claim: it holds the service account's opaque numeric unique ID, a value like `104892101234567890123`, and that number has no stable prefix. Instead of a prefix, the rule should carry the whole numeric ID in `claims.sub` as an exact match.